**I'm joining Compliance API Activity Feed events to our Claude Enterprise plugin inventory on plugin ID, and the events about who can use a plugin won't match. What am I missing?**

You are looking at `plugin_installation_preference_updated`, which is emitted when an installation setting is set or removed. An installation setting controls who can use an organization-owned plugin, for the whole organization or for one group.

This event does not identify the plugin by its `id`. It uses the plugin's `name` together with its `marketplace_id`. Keep both values in the inventory you build from the Plugins API, and join these events on that pair in place of the plugin ID.